**How do I give a Claude Managed Agents session an instruction from Rust?**

*First week with this. I have a `session` back from `create`, and now I want to tell the agent what to do.*

You talk to a session by sending it events. In the Rust SDK (Managed Agents is in beta), build the event with `BetaManagedAgentsEventParams::user_message("...")`, put it into `EventSendParams` along with the session ID, and await `events.send`:

```rust
use anthropic::types::beta::sessions::events::{
    BetaManagedAgentsEventParams as UserEvent, EventSendParams,
};

let events = client.beta().sessions().events();
let event = UserEvent::user_message("Write a script that prints the first 20 primes");
events
    .send(EventSendParams::builder().session_id(&session.id).events([event]).build())
    .await?;
```

The same `send` call carries other events too, such as tool confirmations and custom tool results. If you plan to watch the agent's output, open the event stream before this send, since the stream delivers only later events.